For Claude Haiku 5.5, the usual way of combining a late result with user text in async tools on the Claude Messages API does not apply. A late result is the `tool_result` block sent afterward for a call first answered with `status: "running"`. Claude Haiku 5.5 disregards that block more often when the user's text is in the same message. An application on this model sends the ready result in a request of its own, then sends the user's text after Claude's response.